Building a tool result by hand, rather than letting the runner do it, requires a guard and an execution step in the C# SDK's beta tool runner for the Claude API. The guard skips turns that have nothing to run and leaves state alone, which lets the loop end normally. The execution step calls the tool's `ExecuteAsync` with the tool use block and stores the output under that block's `ID`. The resulting object is a `BetaToolResultBlockParam`, and the block itself is found with `TryPickToolUse`.

```csharp
// Inside: await foreach (var message in runner)
var toolUseBlock = message
    .Content.Select(block => block.TryPickToolUse(out var toolUse) ? toolUse : null)
    .FirstOrDefault(toolUse => toolUse is not null);

if (message.StopReason != "tool_use" || toolUseBlock is null)
{
    continue;
}

var toolResult = new BetaToolResultBlockParam(toolUseBlock.ID)
{
    Content = await getWeatherTool.ExecuteAsync(toolUseBlock, default),
};
```